**Two fixed values among the per-app and per-customer ones**

Several fields that open a Linked billing approval depend on your app or customer: `client_id`, the registered `redirect_uri`, `scope`, `state`, and `user_profile_id`, which says who the customer is. `"response_type": "code"` is sent as well. Two further pairs identify the pushed authorization request, sent by your back end to `auth.claude.com`, as belonging to this Claude Platform OAuth beta feature. They are `"connection_type": "organization_shared"` and `"connection_auth_target": "platform"`.